**Q: Are image size limits identical across all Claude models? I'd like to hard-code one constant.**

One constant won't cover it, because the Claude API has two resolution tiers and each tier has two limits. The long edge is the longer side in pixels, and visual tokens are the units an image costs.

| Tier | Models | Max long edge | Max visual tokens |
|---|---|---|---|
| High-resolution | Claude 4.7 and later models | 2576 px | 4784 |
| Standard | All other models | 1568 px | 1568 |

On the standard tier both numbers are 1568, but they measure different things: one is pixels and the other is tokens. An image has to satisfy both limits of its tier to avoid being downscaled, so store the pair for each tier and select it by the model you call.